**Troubleshooting a RAG ticket classifier built on `VectorDB` and Claude Haiku 5.5**

These entries apply to the Python classifier in the Claude Cookbook guide "Classification with Claude". Its `VectorDB` class retrieves similar insurance tickets with VoyageAI embeddings for retrieval-augmented generation (RAG).

**Embedding calls hit a rate limit.** VoyageAI allows 3 requests per minute (RPM) on accounts that have no associated credit card. `search` works around this by checking a cache first:

```python
if query in self.query_cache:
    query_embedding = self.query_cache[query]
else:
    query_embedding = self.client.embed([query], model="voyage-2").embeddings[0]
    self.query_cache[query] = query_embedding
```

Because `save_db()` runs after every search as well as after loading, cached queries reach the pickle file along with the embeddings and metadata. The cache is stored as JSON inside that file.

**`ValueError: No data loaded in the vector database.`** `search` raises this when there are no embeddings. Run the setup first:

```python
vectordb = VectorDB()
vectordb.load_data(data["train"])
```

**`ValueError: Vector database file not found.`** `load_db()` found no pickle file to restore. Use `load_data` to create a new database.

**Fewer than five examples come back.** The defaults are `k=5` and `similarity_threshold=0.75`, and `k` is a maximum. Scores are computed and ranked from highest to lowest, and only those at or above the threshold are returned as dicts with `metadata` and `similarity`:

```python
similarities = np.dot(self.embeddings, query_embedding)
top_indices = np.argsort(similarities)[::-1]
```

**Examples are relevant but billing labels are still swapped.** Retrieval leaves some edge cases ambiguous. The next step is chain-of-thought prompting, which has Claude Haiku 5.5 "think out loud" before choosing. Step-by-step analysis of intent and tone helps separate "This charge seems wrong" (Billing Dispute) from "I have a question about my bill" (Billing Inquiry).